**Q: My Claude apps gateway allowlist lets through one model version I don't want people using. Can I block only that one?**

Yes. A Claude apps gateway policy has two keys for this, `deniedModels` and `availableModelsMatch`, which block specific models or versions that the `availableModels` allowlist would otherwise permit. A request for a blocked model is rejected with a `400` at `/v1/messages`, and the model is left out of `/v1/models`.

Both the gateway and the CLI enforce these keys, with separate version requirements:

* The gateway's own check needs Claude Code v2.1.299 or later on the gateway server.
* The CLI's check needs v2.1.283 or later on clients. Earlier clients ignore both keys.

The keys go in the policy's `code` or `cli` block, along with `availableModels`.